**My ticket prompt has Claude answer with `<summary>` and `<intent>` tags. What's a simple way to pull those values out in Python?**

Use one regular expression per tag. With the text of the Claude API response stored in `summary_and_intent`:

```python
import re

summary_match = re.search(
    r"<summary>(.*?)</summary>", summary_and_intent, re.DOTALL
)
summary = summary_match.group(1).strip() if summary_match else ""

intent_match = re.search(r"<intent>(.*?)</intent>", summary_and_intent, re.DOTALL)
intent = intent_match.group(1).strip() if intent_match else ""
```

The capture group holds whatever sits between the opening and closing tags, and `re.DOTALL` lets it span line breaks. Calling `.group(1).strip()` returns that content without surrounding whitespace. When a tag is missing, the variable becomes an empty string. Having the two values separately lets you act on each one, for example routing the ticket on the intent alone.